The owner of a small ceramics studio uploads three shots of one mug to Claude: front, top, and a close-up of the glaze. She asks for an ad and assumes Claude might use the best photo and write up the rest.

The QuickDesign skill, from the anthropics/claude-plugins-community repository, sets a hard rule against that. When a user has uploaded multiple photos of the same subject, all of them are passed as references, each with its own `--reference-image` flag. The rule covers a product from front, top and detail, an actor in two outfits, or a setting from two angles, and it applies to nano-banana-2 image edits and Seedance 2.0 R2V (reference-to-video) generation.

The skill calls describing those extra details in prose instead "a regression": the model has to imagine what the words meant and almost always invents details that don't match what the user has. All three mug photos therefore go in.